Every thirty seconds, a loop at a 3D-printing quote service asks whether its agent sessions have changed, downloads the full lists and sifts them in application code. The service runs on Claude Managed Agents, Anthropic's fully managed agent harness, whose endpoints launched in beta under the `managed-agents-2026-04-01` header.

Two additions from May 6, 2026 replace most of that loop. First, Claude Managed Agents gained webhooks, notifications that an application subscribes to. Event types include session lifecycle events and vault lifecycle events, vaults being where agent credentials are held. Subscribing to session events lets the quote service react without constant polling.

Second, the release added filtering and sorting options. Sessions can be filtered by status, and events can be filtered by type or by creation time. When the service does fetch a list, it asks for only the sessions or events it needs.